**Audit log for Claude Code config changes. How, and how do I check it works?**

Add a `ConfigChange` hook, which fires when settings or skills files change during a session, to `~/.claude/settings.json`. Leave the matcher empty and let `jq` append each event to a file:

```json
{
  "hooks": {
    "ConfigChange": [
      {
        "matcher": "",
        "hooks": [
          {
            "type": "command",
            "command": "jq -c '{timestamp: now | todate, source: .source, file: .file_path}' >> ~/claude-config-audit.log"
          }
        ]
      }
    ]
  }
}
```

Each event produces one JSON line holding the timestamp, the source and the file path. To test it, keep a Claude Code session running, change a settings file from a different editor, and then look at `~/claude-config-audit.log`. You need `jq` installed, and note that some changes skip this hook.